**SubQuestionQueryEngine (LlamaIndex, Python)**

`SubQuestionQueryEngine` is a LlamaIndex query engine for complex queries whose answers are spread over more than one document. It breaks such a query into simpler sub-questions and generates answers from them. The Claude Cookbook recipe titled "SubQuestionQueryEngine", published March 1, 2024, demonstrates the engine in a Python notebook with Claude as the LLM, configured as Claude Opus 5.5 (`claude-opus-5-5`). Its example documents are the 2021 10-K filings of Uber and Lyft.